**Q: I've always treated `iat` as optional, and my JWT library only sets `exp`. Does Anthropic's Workload Identity Federation care?**

It does. The assertion JWT that you exchange for an Anthropic access token must carry both claims. `iat` (issued-at time) has to be present and can't be in the future. `exp` (expiry time) has to be present and must be in the future. Configure your library to add `iat`.

The time comparisons have a small tolerance. To absorb clock skew between systems, Anthropic applies a 30-second leeway to `exp`, `nbf` and `iat`. A JWT whose `exp` lies in the past beyond that 30-second window fails the exchange with a 401 `authentication_error`.